**Stopping a Claude API batch from the shell**

With an API key in `ANTHROPIC_API_KEY` and a batch ID in `MESSAGE_BATCH_ID`, one curl command starts the cancellation of a Message Batch whose processing hasn't ended. No payload is sent, so the content length is declared as zero, and the key travels in an `Authorization: Bearer` header.

```bash
curl https://api.anthropic.com/v1/messages/batches/$MESSAGE_BATCH_ID/cancel \
    -X POST \
    -H 'Content-Length: 0' \
    -H 'anthropic-version: 2026-10-21' \
    -H "Authorization: Bearer $ANTHROPIC_API_KEY"
```

This command invokes the Claude API's beta endpoint named Cancel a Message Batch.